**Stopped by hand, and now it refuses messages**

Marcus, a game developer, pressed `x` in `/tasks` to stop a Claude Code helper that was refactoring his inventory code. Later he changed his mind and asked Claude to continue it, but Claude said the agent was cancelled.

That is how Claude Code treats a subagent (an assistant with its own context window) that the user stopped. Whether stopped with `x` in `/tasks` or with an SDK `stop_task` request, it doesn't auto-resume. A message from Claude is refused, and Claude is told the agent was cancelled.

Marcus can resume it himself. While the subagent's row is still in the subagent panel below the prompt input, he types into its transcript. After he has done that, a message from Claude can auto-resume the subagent again.